**Q: After the customizer works out that we use a particular tool, how does it get that tool connected to the plugin?**

In Anthropic's cowork-plugin-customizer skill (knowledge-work-plugins repository), this is Phase 4, Search for Useful MCPs, which starts once the customization items are resolved. MCPs are the connectors to your tools. For each tool identified or changed, Claude is told to take three steps:

1. Search the registry, using category keywords from `references/mcp-servers.md`, or the tool's name if it is already known:
   `search_mcp_registry(keywords=[...])`
2. If the MCP is unconnected, suggest it, and the user completes auth:
   `suggest_connectors(directoryUuids=["chosen-uuid"])`
3. Update the plugin's MCP config file.

The authentication step belongs to you as the user.